Nadia is a solo founder with a terminal open, a workspace ID copied, and no wish to write a program just to retire one test workspace from her Claude organization.

A single curl command does it. Archive Workspace, in the Claude API's beta organization API, is a POST with no body. With `WORKSPACE_ID` and `ANTHROPIC_API_KEY` set in her shell, she runs:

```bash
curl https://api.anthropic.com/v1/organizations/workspaces/$WORKSPACE_ID/archive \
    -X POST \
    -H 'Content-Length: 0' \
    -H 'anthropic-version: 2026-10-21' \
    -H "Authorization: Bearer $ANTHROPIC_API_KEY"
```

`-X POST` sets the method, `Content-Length: 0` declares the empty body, and the `Authorization` header carries her key as a bearer token. A successful call returns HTTP 200 with a `BetaWorkspace` object, where Nadia can read the `archived_at` timestamp.